A platform engineer is writing an internal guide to the integrations his colleagues use with Claude. For the one that handles cloud discount purchasing, he needs the exact names of the tools dealing with purchase plans.

The Archera connector in the Claude marketplace lets users build, compare, edit and apply commitment plans for AWS, Azure and Google Cloud. Its listing includes twelve tools whose names refer to commitment plans:

```
apply_commitment_plan
copy_commitment_plan
commitment_plan_comparison
commitment_plan_details
commitment_plan_line_items
commitment_plan_recommended
commitment_plan_renewal_commitments
commitment_plan_template_details
commitment_plans_default
commitment_plan_covered_resources
commitment_plan_covered_resources_attributes
commitment_plan_covered_resources_summary
```

He should copy the spelling carefully: `commitment_plans_default` uses the plural "plans", while the other eleven use the singular "plan". Archera names the plan types as Recommended, Balanced, High Savings and Agent-Built. His colleagues work with these plans by asking Claude in plain language.